An oncologist designing a trial of an infused immunotherapy wants certain complications flagged for closer watching than ordinary side effects, and she needs a starting list.

Anthropic's clinical-trial-protocol skill calls these events of special interest: intervention-specific events requiring special monitoring, written into protocol subsection 8.3.8. For drugs and biologics it lists:

- Infusion reactions: hypersensitivity, cytokine release syndrome
- Immune-related adverse events, for immunotherapy: pneumonitis, colitis, hepatitis, endocrinopathies, dermatitis, neuropathies
- Organ-specific toxicities: cardiotoxicity, nephrotoxicity, hepatotoxicity, neurotoxicity
- Hypersensitivity reactions: anaphylaxis, severe allergic reactions
- Tumor lysis syndrome, for oncology interventions

Her product is infused, immune-acting and aimed at cancer, so the two conditional entries (immunotherapy and oncology) both apply. The skill has all such events reported to the sponsor within 24 hours. Its protocols are preliminary, are not medical advice and require professional consultation.